**Worked example: three lookups, with and without programmatic tool calling**

A support agent built on the Claude API has to read a customer's profile, look up that customer's orders and check inventory. Each step is a tool call, and each depends on the one before.

*Standard tool use.* Every call is a round trip. Claude calls the profile tool, the profile lands in Claude's context, and Claude reasons about it before calling the order tool. The order list then enters the context, Claude reasons again, and the inventory call follows. Three sequential actions produce three round trips, each adding latency and tokens, even though most of the intermediate data is never needed again.

*Programmatic tool calling (PTC).* Here Claude composes the calls into a script, writing code that invokes the tools as functions. The script runs in the code execution container. The same task now proceeds like this:

1. The script calls the profile tool. The container pauses, the call is executed, and the result returns to the running code, not to Claude's context.
2. The script calls the order tool in the same way and filters the list down to the orders that matter.
3. A loop checks inventory for each remaining item.
4. The script produces its final output, which is the only thing that returns to Claude.

The calls made during those pauses can be executed client-side or server-side. Loops, filters and branches are all available, since the script uses normal control flow. Token cost scales with the final output, so the full order list does not drive it.